A chess-coaching app shows each player a count of the opening notes that its Claude Managed Agents have saved in that player's memory store. A player resets their profile, the app deletes the store, and the counter still reads 240 because the code expected one removal notice per note.

Deleting a memory store cascades to the memories and memory versions inside it, and none of them sends a webhook. The single `memory_store.deleted` event is the signal for everything. When it arrives, clear all the rows tied to that store in one step, without trying to fetch the store, since no object is left. The event also fires when the deleted store was already archived.

Individual memories emit no webhook events at any other time either, and there is no `memory_store.updated`. To track per-memory changes while a store exists, poll the memory-versions endpoints.